Scheduled exports that a plant already produces, arriving at a predictable location on a predictable rhythm, are what the Claude for Manufacturing plugin builds on in place of "connect to the MES." Setup follows four moves: find out where the files arrive, list the folder's real contents, establish what each file is, and note per file how often it refreshes and what window it covers. This is group 3 of the `onboarding` skill's interview, Export folder and dropped files.